**Which databases can back a Claude apps gateway?**

A team that already runs a distributed SQL database with a Postgres-compatible interface cannot use it for the Claude apps gateway. Speaking the Postgres protocol is not enough, and databases that offer only that are unsupported. The gateway keeps its state in real PostgreSQL, no older than the gateway's minimum version. Whether the team operates that PostgreSQL server itself or uses a managed offering is its own choice, since both are accepted.